**We received documents through disclosure in an English case. Can we reuse them in a separate dispute?**

Generally not without an exception, according to the privilege-log-review skill in Anthropic's claude-for-legal litigation-legal plugin. The skill says that in England & Wales, under CPR 31.22, documents obtained through disclosure are subject to the implied undertaking, meaning they may be used only for the purpose of the proceedings in which they were disclosed. It lists three exceptions: the court grants permission, the disclosing party consents, or the document has been read in open court. Using the documents for a different matter, a different claim or a commercial purpose without permission is, in the skill's words, a contempt.